Some teams want coworkers to start using a Claude Console organization the moment they ask to join, with no wait for an admin's review. Organization discovery, which offers people with a matching business email address the option to join during sign-up and is unavailable under single sign-on (SSO), has a mode for this. The requester becomes a member at once, with immediate access limited to the workspaces and resources their role permits. An Admin gets this behavior by setting New member approval to "Approve automatically."